**Does parallel work multiply runtime cost?**

Three threads active over the same ten minutes of a Claude Managed Agents (beta) session do not produce thirty minutes of session running time. Overlapping activity from concurrent threads is counted once at the session level, and the runtime part of the session's cost is priced on that duration. To see it, read the session's `usage.active_seconds`, which Go and C# expose as `Usage.ActiveSeconds` and which PHP and Java expose as `usage.activeSeconds`.